**Questions and answers: turning on SCIM for Claude in Google Workspace**

*What does SCIM do, and who can use it?*
SCIM provisions people into a Claude organization automatically from Google Workspace. Enterprise plans and eligible Console organizations have it. A Team plan does not, and can use JIT (just-in-time) provisioning in its place.

*Where is it configured?*
It is set up in the custom SAML app named "Claude" in the Google Admin console. Find the Autoprovisioning section of the app's settings and click "Configure autoprovisioning." You may first have to enable the feature in Google Workspace admin settings.

*What do I enter?*
Supply the Endpoint URL and the Access token, both shown in the WorkOS setup flow in your Claude organization's settings. Next, map the `primaryEmail` attribute to the Claude email field. Enable provisioning and save.

*Some of our staff have several addresses. Does that matter?*
It does. SAML sign-in and SCIM provisioning must each use `primaryEmail`. When a person has aliases, confirm that their primary Google email is the same address SCIM sends to Claude.

*How do I decide who gets access?*
Click "User access" in the app's settings, enable the app for the appropriate Organizational Units or groups, and click "Save." For example, an admin rolling Claude out to engineering would enable the app for that Organizational Unit.

*How can I tell that it worked?*
Make two checks. With SCIM enabled, the provisioned people should appear in the Claude organization's member list. Separately, a test user who logs in through single sign-on should land in the organization's workspace.